The general counsel at Hana's company likes review memos laid out a particular way, and Hana keeps reformatting Claude's drafts to fit. She also reads every row with equal care because she can't tell which ratings deserve a second look.

Two small changes improve a contract review draft in Claude Cowork. For format, Hana drops an example she likes, such as a past memo that the general counsel approved, into the working folder. Claude matches its structure and voice.

For checking, she adds one line to her prompt:

```
flag anything you're not confident about
```

The flags tell her where to look first when she reviews the draft.